**Show me concrete error handling for a file read in an Agent Skill's Python script.**

Wrap the read in `try` and give each expected failure its own response:

```python
def process_file(path):
    """Process a file, creating it if it doesn't exist."""
    try:
        with open(path) as f:
            return f.read()
    except FileNotFoundError:
        # Create file with default content instead of failing
        print(f"File {path} not found, creating default")
        with open(path, "w") as f:
            f.write("")
        return ""
    except PermissionError:
        # Provide alternative instead of failing
        print(f"Cannot access {path}, using default")
        return ""
```

A missing file leads to a printed notice, a new empty file, and a return value of `""`. A permission problem produces a different message and also returns `""`, with no file written. Neither case ends in a failure. This follows the Agent Skills principle that bundled scripts handle error conditions explicitly and do not defer them to Claude.